A site reliability engineer leaves long Claude Code sessions running with Remote Control. She worries about what happens to them when the server credential expires, especially if that coincides with a server outage, and she has been restarting everything as a precaution.

Remote Control's handling of that case improved in Claude Code 2.1.288, released on October 2, 2026. The release improved recovery from an expired server credential in two ways. Sessions stayed connected while the credential was being renewed. If renewal gave up after a server outage, the sessions were kept.

Renewal can still give up after an outage; the improvement is that her sessions survive when it does. To benefit, she makes sure that her installation is on 2.1.288 or later, which this command reports:

```
claude --version
```